The `Activity` object in the Compliance API carries five fields that join against events in a security information and event management (SIEM) system such as Splunk, Datadog, Microsoft Sentinel, or Cribl. `actor.user_id` matches your identity provider's stable user identifier. `actor.email_address` matches directory email when a stable ID is unavailable. `actor.ip_address` joins to network, VPN, and endpoint logs. `actor.user_agent` joins to endpoint and device inventory and to the client app that made the request. `created_at` supports time-window correlation across any source.